**Cutting thinking time while staying at `max` effort**

To keep `xhigh` or `max` effort on Claude Fable 5.1 but get much shorter thinking on a long prose or code request, finish the user message with Anthropic's long-output note. The note must state the request's actual `max_tokens` value where its template shows `[max_tokens]`. For a request with `max_tokens` set to 64,000, its opening sentence becomes:

```text
Everything produced in one reply, including any reasoning or drafting done before the reply, counts toward a single limit of about 64,000 tokens.
```